**Q: How do I make an MCP widget match the host's dark mode? My images also disappear when I try.**

Anthropic's `build-mcp-app` skill (in the `mcp-server-dev` plugin) handles this through `app`, the widget's instance of the `App` class from `@modelcontextprotocol/ext-apps`. Read the theme after `connect()`, and use `app.onhostcontextchanged` for live updates:

```js
await app.connect();
const theme = app.getHostContext()?.theme;
```

For styling, the skill advises toggling a `.dark` class on `<html>`, keeping colors in CSS custom properties with a `:root.dark {}` override block, and setting `color-scheme`. As for the images, check for `mix-blend-mode: multiply`. The skill says to disable it in dark mode because it makes images vanish.